**The tab title in agent view**

While agent view is open, Claude Code sets the terminal tab title to report how many background sessions are awaiting input. With two sessions waiting, the title reads `2 awaiting input · claude agents`. With none waiting, it is simply `claude agents`. Agent view is the research-preview session list that the `claude agents` command opens, and the title behavior applies only while it stays open.